The Analytics API key is created on the API settings page in claude.ai (**API** under **Organization settings**) and is meant for the Claude Enterprise Analytics API. It gives no access to the Compliance API. The same is true of the Claude API key, whose prefix is `sk-ant-api03-...`: it comes from the API keys page in the Claude Console, and its job is calling Claude models through the Claude API.